"Can it handle what's inside the doc, including a photo?" asks Lucía, a pastry chef who keeps her bakery's recipes in Superhuman Docs. She wants to work with Claude on reading a recipe, changing a step, copying it as the base for a variation, and adding a picture of the finished tart.

The Superhuman Docs plugin for Claude, listed in the Claude marketplace, provides four content tools. A tool is a named operation that the plugin makes available to Claude. The four are:

- `content_read`
- `content_modify`
- `content_duplicate`
- `content_image_upload`

Their names line up with Lucía's four wishes in order: reading, modifying, duplicating and uploading an image. These content tools are listed separately from the plugin's document, page and table tools, and they all share the `content_` prefix.